A genealogy site's config file sets Claude Mythos Preview for its family-history helper, which will launch on Google Cloud with Microsoft Foundry as a second host. Researchers chat for hours, and the plan calls for condensing the session each time a family branch is finished.

The fitting feature is on-demand compaction, a Messages API beta that returns a signed summary block for a request carrying `"compaction": {"type": "summarize"}` and the `compact-2026-09-04` header. The model setting conflicts with the plan. Claude Mythos Preview is listed for the feature on the Claude API, but not on Claude Models on Google Cloud (Anthropic managed or Google managed), and not on Microsoft Foundry (hosted on Anthropic or hosted on Azure).

Claude Mythos 5.2, Claude Mythos 5.1 and Claude Mythos 5 are listed on both Google Cloud offerings and on Anthropic-hosted Foundry. Azure-hosted Foundry lists no Mythos model for compaction.